Two Google Cloud offerings and two Amazon offerings carry similar names but follow different retirement calendars. Claude Models on Google Cloud (Google managed) and Amazon Bedrock are run by partners, who choose their own dates. Claude Models on Google Cloud (Anthropic managed) and Claude Platform on AWS are run by Anthropic, and on November 23, 2026 they received the same retirement date as the Claude API, January 22, 2027. The model that this date applied to is Claude Opus 4.5, with the ID `claude-opus-4-5-20251101`.